Claude Tag, in beta on Team and Enterprise plans, gives Slack users three surfaces for reaching Claude. Channel tagging means mentioning @Claude in a channel to assign a task and then following its progress in the thread. A direct message starts a private conversation with @Claude. The AI assistant panel opens on the right side of the Slack window after a click on the Claude icon in Slack's AI assistant header, and it makes Claude accessible from anywhere in the Slack app.